The Zoom plugin's Video SDK Android runbook covers teardown and upgrades in its fifth check, "Confirm Cleanup + Upgrade Posture." It advises leaving or ending the session and releasing helper/client resources. It advises removing listeners, so that callbacks are not duplicated on rejoin. For upgrades, it says to re-check SDK version compatibility before deployment updates. The partner-built Zoom plugin that contains the runbook is in Anthropic's `anthropics/knowledge-work-plugins` GitHub repository.